**Q: Text search turns up nothing useful, but I know email validation lives somewhere in this repo. Can Claude Code find it?**

Describe the behavior to Claude Code instead of guessing at filenames or search strings:

```
> where do we validate email addresses in this codebase? I want to add a new rule
```

Claude Code searches the repository and opens the candidate files. It returns file paths and line numbers, along with enough surrounding context for you to identify the correct match. If the behavior appears in multiple locations, Claude Code indicates which one is the source of truth. Use this approach whenever you know a behavior exists in the codebase but a filename or simple text search doesn't locate it.